# Tutorial: preparing Claude Fable 5.1 to answer questions about a recorded presentation

Imagine a video of a conference talk whose slides are crowded with charts, and a user who wants the values behind one of them. This is a complex visual input. Claude Fable 5.1 does its best work on such inputs when it can iterate: analyze what it sees, crop into the part that matters, and check its finding visually. The steps below build an environment that allows that cycle.

**Step 1: run the model as an agent.** Repeated analysis and verification need tool calls, so Claude Fable 5.1 should operate in an agent loop with access to a container, an environment where it can work with files and run code.

**Step 2: put the raw media in the container.** The container holds the raw visual input. For photographs or chart exports, that means the images. For this task the input is video, so the raw video file goes in. The setup is meant for both kinds of media.

**Step 3: add image-processing libraries.** Basic libraries are what the container needs. PIL and OpenCV are two examples.

**Step 4: ask the question.** With the file and the libraries at hand, the model has the means to examine a slide, crop to the chart's legend or axis labels, and look again to confirm a reading before it answers.

An agent, a container with the raw images or videos, and basic libraries together make up the arrangement that yields the full vision benefit from Claude Fable 5.1.